**Giving reference and query the same genes**

For scANVI label transfer, reference and query must use the same genes. One pipeline achieves this by picking highly variable genes on the reference (3000 unless `n_top_genes` is changed) with `sc.pp.highly_variable_genes`, `flavor="seurat_v3"` and `layer="counts"`, after copying the reference's `X` into `layers["counts"]`. The reference is cut down to those genes, and the query follows:

```python
adata_ref = adata_ref[:, adata_ref.var["highly_variable"]].copy()
adata_query = adata_query[:, adata_ref.var_names].copy()
adata_query.layers["counts"] = adata_query.X.copy()
```

These steps belong to `transfer_labels`, the function in the scvi-tools label transfer reference from the bio-research plugin of Anthropic's knowledge-work-plugins repository.